GetSearchablePDF, a Claude marketplace connector that adds a searchable text layer to scanned PDFs and images, is used from inside a conversation. The user attaches a PDF and asks Claude to make it searchable. A panel then appears in the conversation and shows progress, followed by a Download button for each file. The connector handles up to 10 files at a time.